**Q: An MCP SEP has a status inside its markdown file and labels on its pull request. Who keeps those two from drifting apart?**

The sponsor does. Under SEP-1850, accepted on 2025-11-28, each Model Context Protocol (MCP) proposal, or SEP, is championed by a sponsor, who is a Core Maintainer or Maintainer, and managing status transitions is among that person's responsibilities.

The job has three parts. The sponsor makes sure the `Status` field in the SEP markdown file is accurate. The sponsor applies matching labels to the pull request so that they stay in sync with the file. The sponsor also communicates each status change through a comment on the pull request. Authors should request a status change through their sponsor rather than editing the field or labels themselves.